A dashboard for a tax-preparation assistant has shown zero dropped reasoning blocks for a month, and the team is ready to close its audit. The dashboard counts entries in `input_transformations`, the response field where Claude Platform reports replayed `thinking` blocks that it dropped.

A zero there can be meaningless. The field appears only when the request carries the `thinking-binding-controls-2026-08-01` beta. Without that beta the response has no `input_transformations` at all, and drops happen silently, so the quiet dashboard says nothing about whether the conversation history was edited.

The team should verify that the beta name actually arrives. On Amazon Bedrock's InvokeModel API it belongs in the body's `anthropic_beta` array, since a header isn't read for betas there. On Google Cloud it must share one comma-separated `anthropic-beta` header with any other betas. The platform also has to accept the beta, which not all platforms do for every beta.